**What problem do "refusal fallbacks" solve?**

*I keep seeing the term while starting a Go project on `claude-fable-5-2`. What are they, and can I ignore them?*

They deal with a request to Claude Fable 5.2 ending on a policy decline. With a fallback configured, another model serves the declined request. The feature is opt-in, which means that ignoring it has a concrete result: a refused request simply stops.

The recommended default for `claude-fable-5-2` code is to opt in. On the Claude API and Claude Models on Google Cloud (Anthropic managed), you do that with the beta `Fallbacks` parameter on `client.Beta.Messages.New`, plus the `anthropic.AnthropicBetaServerSideFallback2026_07_01` beta. On other platforms, register the client-side middleware from the Go SDK's `lib/betafallback` package.